# Three places a Claude system instruction can live

A system instruction tells Claude how to behave, as distinct from what the user says. Where it goes depends on when you learn that you need it and which product you use.

| Place | Product | Suits |
| --- | --- | --- |
| Top-level `system` field | Messages API | Instructions known before the first turn |
| Message with `role` `"system"` in `messages` | Messages API | Instructions that arise partway through |
| `system.message` event | Managed Agents | Instructions that arise during a session |

**The top-level field.** It sits ahead of all messages, so it belongs to the stable prefix that prompt caching reuses on later turns. The same position makes it costly to revise: an edit alters the very start of the prompt, and the cache is invalidated for all that comes after.

**The appended message.** A mid-conversation system message avoids that loss on supported models such as `claude-sonnet-5-6`. It is stable on Microsoft Foundry, Claude Platform on AWS, Amazon Bedrock, the Claude API, and both the Anthropic-managed and Google-managed forms of Claude Models on Google Cloud. One limit applies to Bedrock's `bedrock-runtime`, where InvokeModel supports it and Converse does not. As a request-shape capability of the Messages API, it passes through the standard inference path, and nothing is kept server-side once the response is returned. It is eligible for zero data retention (ZDR), subject to the restrictions on Covered Models.

**The event.** An agent in Managed Agents has its own `system` field, and that field is fixed for the length of a session. A `system.message` event adds an instruction that takes effect on that turn and continues through all later turns.